**Q: Scapegoat plugin, the gates. What are they, and does order matter?**

The Scapegoat plugin for Claude contains a component also named `scapegoat`, and its marketplace listing says this component runs each task through eight gates in order. The first seven are:

1. mandate
2. evidence
3. precedent
4. proof
5. substance
6. ripples
7. diff

An eighth gate follows those seven. The sequence is part of the description, since the listing specifies that the gates run "in order." The purpose given for the component is to hold every change to the owner's standard, so that the same nitpick is never said twice.